A contractor joins a team making a bird-watching journal app and is told, "We get Claude on Google Cloud, the version Google manages." Typing `from anthropic import Anthropic` in her editor, she sees a suggestion with Google's name in it and nearly accepts it.

That suggestion, `AnthropicGoogleCloud`, is the client for a different offering: Claude Models on Google Cloud (Anthropic managed). It is in beta and is installed with `pip install "anthropic[google_cloud]"`. Her team uses Claude Models on Google Cloud (Google managed), and the Anthropic Python SDK's client for that is `AnthropicVertex`. The class comes with the base `anthropic` package, and the `vertex` extra installs its additional dependencies:

```bash
pip install "anthropic[vertex]"
```

```python
from anthropic import AnthropicVertex
```

The question that separates the two classes is who manages the offering: Google managed means `AnthropicVertex`, and Anthropic managed means `AnthropicGoogleCloud`.